**I deploy with the Helm chart, so Vault's Kubernetes auth is the obvious choice, right?**

Not with the chart. The `kubernetes` login method for a HashiCorp Vault `secret_store` on self-hosted Claude Managed Agents logs in with the server pod's service account token, and the server Helm chart gives its pods no such token. Chart users can use `approle` instead. The `kubernetes` method is meant only for a Kubernetes install of your own in which the server pod does have a service account token. There, this line goes inside `secret_store`:

```yaml
  kubernetes: { role: cma-server }
```

Be careful with the binding on the Vault side. The Vault Kubernetes role must be bound to the namespace and service account of the server. Don't bind it to `cma`, which is the sandboxes' namespace.